**Q: A list of possible causes doesn't get my line running. What else does the Claude for Manufacturing diagnosis give per cause?**

The breakdown-diagnosis skill in Anthropic's Claude for Manufacturing plugin orders candidate causes by likelihood, and each candidate carries three things:

1. The evidence supporting it.
2. What to check first, which is the cheapest and fastest test that would discriminate between this candidate and the next one.
3. The expected fix and the repair path.

The skill singles out the second item as the one that saves time. Its argument is that ranking three causes is useful, while naming the five-minute check that eliminates two of them is what shortens MTTR (mean time to repair). Plant lockout procedure comes first: every diagnosis opens with a lockout line before anything sends someone to the machine.